**Q: Claude Code's `/config` shows two push settings. I only want my phone to buzz when Claude is waiting on me for a permission. Which do I pick, and are they mutually exclusive?**

Enable **Push when actions required**. That option covers mobile notifications for permission prompts and questions. The other, **Push when Claude decides**, enables proactive notifications. They aren't mutually exclusive: you can turn on either one or both by running `/config` in your terminal.

Both apply to pushes sent while Remote Control is active, meaning your local Claude Code session is connected for use from the Claude mobile app or claude.ai/code. They also need feature-flag fetching on and the Claude app for iOS or Android, signed in with the same account and organization and permitted to send notifications.